**Which GitHub identity the Claude Code action uses**

By default, a workflow running `anthropics/claude-code-action@v1` acts on GitHub as the Claude GitHub app installed at setup, with no token supplied by you. What allows that sign-in is the `id-token: write` entry in the workflow's permissions. To have the Claude Code GitHub Action authenticate some other way, supply a token through the optional `github_token` input; overriding the app is the only reason to set it.